A tinydot site's settings and appearance are changed in two places: the root `index.md` frontmatter for its template's colors, and `settings.json` for menus, lists and pages. In Claude, the Tinydot marketplace plugin provides a slash command for making both kinds of change, and its name is `/customize`.